**Four misconceptions about Claude Managed Agents sessions**

Each claim below concerns the session event stream of Claude Managed Agents, a beta feature that uses the header `managed-agents-2026-04-01`.

**"The stream only carries what the agent says."** Agent events are one of three families that a session sends to your application. Session events and span events arrive as well, and between them the three report both the state of the session and the progress of the agent. A listener that looks only at `agent.message` would miss `session.status_idle`, for example.

**"Streaming means the reply appears word by word."** Response text comes in `agent.message` events, which are buffered. The session emits one only after the model request that generated the text has finished. An interface that has to display text during generation needs response previews with event deltas.

**"One list of event names serves both the stream and webhooks."** Webhook event types form a separate set. Some names differ from their stream counterparts: the stream emits `session.status_idle`, whereas the webhook type is `session.status_idled`. Code shared between a webhook receiver and a stream consumer has to allow for such differences.

**"A transcript disappears when the session stops working."** Sessions in Managed Agents are stateful resources, and transcripts persist until you delete them. The feature is also not eligible for Zero Data Retention (ZDR), apart from self-hosted Managed Agents under Legacy ZDR, which is the only exception.